A shortcut that merges a new sign-in into whichever account holds the same email address is safe to use only if it obeys all the linking rules, the exact address comparison among them. Two shortcuts fall under this condition: an authentication library that links accounts by email, and an upsert (insert or update) keyed on the address. If either one skips a rule, don't use it. The rules to check against are those of Step 5, create or link the user's account, in the beta Sign in with Claude flow.